**Why typing in the missing database user is risky**

Midway through an upgrade, a fitness-coaching app's stack won't start and names a variable that has no value. The developer figures that she can add one line by hand and move on.

In self-hosted Claude Managed Agents on Docker Compose, the error is:

```text
required variable CMA_PG_USER is missing a value
```

It appears when `.env` lacks the database and volume names that the `keep-names.sh` script records. Her shortcut is dangerous: with only `CMA_PG_USER` set, or with a wrong volume name, the stack comes up with an empty database.

During an upgrade, she should leave `CMA_PG_USER` and the other names alone unless the script's own error asks for them. The proper fix is to run `keep-names.sh` again so that it writes the names to `.env`.